**`ANTHROPIC_BASE_URL` and buffered inline comments**

A custom `ANTHROPIC_BASE_URL` changes how Claude Code Action treats buffered inline comments, which are those created through `mcp__github_inline_comment__create_inline_comment` without `confirmed: true`. Ordinarily the action classifies them after the session ends, posting real review comments and filtering test or probe comments. When a custom `ANTHROPIC_BASE_URL` is in use, the buffered comments are posted without being classified.